**Q: My token endpoint parses JSON bodies and requires `scope`. Will that work when Anthropic exchanges a Claude Managed Agents grant?**

Neither assumption holds. For workload authorization grants (beta, available by request), Anthropic sends a form-encoded POST with `grant_type` set to `urn:ietf:params:oauth:grant-type:jwt-bearer`. The grant, a JWT identifying the agent, travels in `assertion`, with no client ID or secret. The `resource` parameter carries the value from your protected resource metadata, and `scope` (here `tickets:read`) might be missing. Line breaks are added for readability:

```http
POST /token HTTP/1.1
Host: auth.example.com
Content-Type: application/x-www-form-urlencoded

grant_type=urn%3Aietf%3Aparams%3Aoauth%3Agrant-type%3Ajwt-bearer
&assertion=eyJhbGciOiJFUzI1NiIs...
&resource=https%3A%2F%2Fmcp.example.com%2Fmcp
&scope=tickets%3Aread
```

Parse the body as `application/x-www-form-urlencoded`, and treat `scope` as optional.